**I'm going through marketplace plugins and noting what each one exposes to Claude. Which tools come with CarGurus, and how many are there?**

The CarGurus plugin for Claude provides two tools, and its Claude marketplace listing names them as follows:

- `vehicle-listing-detail`
- `vehicle-listing-search`

Both names begin with `vehicle-listing`, one ending in `detail` and the other in `search`. They sit alongside the plugin's described abilities, which are searching vehicle listings by specific criteria like price, make, model or mileage, or by broader needs, and exploring the matching listings with photos, full vehicle specifications, safety information and dealer details. For your notes, the count for CarGurus is two.